Wen's sign-in code for a design-review tool strips dots and plus tags from addresses, and tokens signed by Claude carry a subject value that matches nothing in her database.

Under Enterprise Managed Auth for connectors (Claude Team and Enterprise plans), a Claude-issued identity assertion, the signed JWT her authorization server receives, is matched by `email`. Its `sub` is opaque and optional to store. She compares the whole address, ignores letter case, and keeps dots and plus tags.

She may sign someone in by `email` only when her service has verified that user's address, or when the address is on an email domain the customer's workspace has verified. An issuer URL isn't a secret, and whoever runs an identity provider can put any address in `email`. Someone could therefore register another customer's issuer URL, or their own identity provider, in a workspace they control.